An in-house regulatory lawyer at a logistics company learns that an agency has proposed a rule and opened a window for public feedback. She wants one place to see what is open, when it closes and what her team decided. The Regulatory Counsel plugin (regulatory-legal) in Anthropic's claude-for-legal GitHub repository has a skill for this called `comments`. It reviews open comment periods on NPRMs (notices of proposed rulemaking), logs decisions and tracks deadlines. It is meant for the time when an NPRM has a comment window open. She runs it without arguments to see the open periods, or adds the optional `--decide` argument with a comment ID to record a filing, not-filing or waived decision.

```
/regulatory-legal:comments
/regulatory-legal:comments --decide CMT-001
```